While prototyping a code tutoring site, a developer copies her project's `.env` file into the agent's workspace so that the sample apps will run. The file includes the key that her backend uses to talk to Claude. She also relies on confirmations to gate the agent's riskier calls.

Those two choices conflict. In Claude Managed Agents with async tools (beta, header `managed-agents-2026-04-01`), the agent calls tools from scripts, and a script can act with any credential that its calls can use. A script whose calls can use a Developer API key or a Claude API access token can confirm its own call, which means that no person has to answer.

The rule is to give the agent neither a Developer API key nor a Claude API access token. She strips the key from the workspace copy and checks that no tool call can use one through other files or environment variables.